Testing the Security posture allowlist rule, which alerts in your security information and event management (SIEM) system when someone off your list changes an attestation, takes one attestation and one clear. Pick a person who can attest but is not listed. Have them attest to a control that has no attestation and whose result no one relies on, then clear it. The attestation can change that control's result until it is cleared, and both activities may take a while to reach the Compliance API Activity Feed.